A maintainer who inherits code that calls `claude-sonnet-5-5` may have a naming question and a timing question, and each has its own Claude Platform page. For the timing question, which asks what lifecycle stage Claude Sonnet 5.5 is in and what retirement commitment applies, the page is "Model deprecations" (https://platform.claude.com/docs/en/about-claude/model-deprecations). For the naming question, which asks how IDs, aliases and pinned snapshots work, it is "Model IDs and versioning" (https://platform.claude.com/docs/en/about-claude/models/model-ids-and-versions).